**Michael Griffiths on Claude and automated customer care: what was his point?**

Griffiths, a Senior Director of Data Science quoted on Anthropic's customer support solutions page, said that "Claude fundamentally changes what's possible in automated customer care." His reason is the ability to hold nuanced, context-aware conversations through secure enterprise channels. According to Griffiths, that ability "opens up entirely new possibilities for how companies and customers interact." The view is his own, given as a customer testimonial, and it refers to Claude in general without identifying a model version or a particular channel.